**Can I fix what my agent remembered without starting a session?**

*My Claude Managed Agents agent saved a wrong note to its memory store. Do I have to launch a session and ask it to edit the file?*

No session is needed. A memory store (public beta) is a workspace-scoped collection of small text documents that persists across sessions, and your own code can manage those documents through the API. In the Python SDK, the host-side methods live under `client.beta.memory_stores.memories`, including `list`, `retrieve`, `create` and `update`. They suit three jobs: review workflows, correcting bad memories like yours, and seeding a store out-of-band. For your case, list the store to find the entry, retrieve it, then update its content. The SDK sets the `agent-memory-2026-07-22` beta header on these calls automatically.